**Paused means parked, right? I was planning to leave a Managed Agents workflow run paused over the weekend and change the session's agent meanwhile.**

Both halves of that plan have a problem. In Claude Managed Agents (beta), a workflow run, the background execution of a program that the agent wrote to coordinate many agents, stays open while paused. An update to the session's `agent` therefore returns 400 with `error.details.error_code: "workflow_run_open"`.

The pause also doesn't freeze time. The run's lifetime keeps passing, and a paused run ends by itself only when that lifetime is over, so you could come back to a run that finished with `timeout_error` and never resumed. If you need the run out of the way sooner, send a `user.message` asking the agent to stop its runs.